A contractor named Tomás copies the correct ID of his client's organization-wide notification endpoint into Terraform, yet the lookup comes back with a 404, as if nothing were there. He wonders whether he mistyped something.

He is using `anthropic_beta_organization_webhook`, a data source in the Anthropic Terraform provider (public beta) that reads a webhook endpoint owned by the organization rather than by a workspace. It needs an organization-level credential, and the API returns a 404 in two documented cases. One is that Anthropic has not enabled the feature for the organization. The other is that the `org:admin` token is tied to a workspace other than the default one.

Tomás therefore has two things to check besides the ID: which workspace his `org:admin` token is tied to, and whether Anthropic has enabled the feature for his client's organization.